A shipping clerk looks at a completed freight form and sees the company name sitting outside its blank. The PDF has no fillable fields, and Claude placed the text by coordinates. Where should the troubleshooting begin?

FORMS.md in the pdf skill of Anthropic's anthropics/skills repository ties the check to how the coordinates were obtained. For Approach A, structure extraction, Claude confirms that it is using PDF coordinates from form_structure.json with `pdf_width`/`pdf_height`. For Approach B, visual estimation from page images, it confirms that image dimensions match and that coordinates are accurate pixels. For the Hybrid Approach, which mixes both, it ensures the conversions are correct for visually estimated fields. Those conversions are:

```
pdf_x = image_x * (pdf_width / image_width)
pdf_y = image_y * (pdf_height / image_height)
```